**Is there an official Claude library for my language, or only Python?**

*I'm new to this. My team isn't a Python shop, and I was about to write my own HTTP wrapper with retry logic.*

Check the SDK list before writing that wrapper. Anthropic offers client SDKs for Claude Platform in many popular languages, including Python, TypeScript, C#, Go, Java, PHP and Ruby. A Rust SDK exists too, and it is in beta. The client SDKs come with streaming, retries and error handling built in, which covers the retry logic you planned to write. They install with familiar tooling, for example `npm install @anthropic-ai/sdk` for TypeScript, `dotnet add package Anthropic` for C#, and `bundle add anthropic` for Ruby.